An accuracy threshold and a cost threshold make up one sample benchmark set for a support ticket classifier built on Claude:

* **Accuracy:** 95 percent, out of 100 tests.
* **Cost per classification:** a 50 percent reduction on average, across 100 tests, from the current routing method.

Accuracy comes from comparing the intent that Claude predicts with each test ticket's actual intent, and cost is calculated from the input and output tokens used. Both figures are examples of thresholds, and each team establishes its own.